**Ordering the work of one improvement attempt**

Someone trying to raise the eval score of an app built on Claude, or to lower its cost or latency while quality holds, repeats four activities. First they work out what to change, second they make the change, third they execute the eval, and last they write down the outcome. Eval hill-climbing names these stages analyze, apply, run and record, fixes them in that sequence, and calls one complete pass a round.